# Asking a quick question without cluttering a Claude Code session

Two hours into refactoring a payments module with Claude Code, Priya forgets which file Claude said held the retry logic. She wants to ask, but every small detour she types becomes part of the conversation about the refactor.

Claude Code's `/btw` command fits this moment. It asks a side question about the current session, and the exchange isn't added to the conversation. She types the command at the very start of her message, because Claude Code only recognizes commands there, and the text after it becomes the question:

```
/btw which file did we decide holds the retry logic?
```

The syntax is `/btw [question]`. Priya uses it for questions about the session that shouldn't add to the conversation history, and the refactoring thread stays as it was before she asked.